The autonomy block and the "Delivering work" block are two system prompt additions that Anthropic provides for Claude Fable 5.1 to mitigate turns that end too early. The autonomy block, which begins "You are operating autonomously," tells the model not to ask about work that was already requested and to perform the next steps it has stated. The "Delivering work" block establishes the user's request as the scope of the deliverable. Anthropic recommends using the pair. With a limited prompt length, the autonomy block by itself retains most of the effect.